**I'm pretty new to this, so apologies if it's obvious. Can the Wingify plugin for Claude work with the rules on feature flags too, and what are those tools called?**

It can. Feature flag rules have six tools of their own in the Wingify plugin for Claude, all prefixed with `fe_`. To create rules, use `fe_create_feature_flag_rules_tool`. To read one rule, use `fe_get_feature_flag_rule_tool`, and to list them, use `fe_list_feature_flag_rules_tool`. A rule is changed with `fe_update_feature_flag_rule_tool`, rules are toggled with `fe_toggle_feature_flag_rules_tool`, and a rule is removed with `fe_delete_feature_flag_rule_tool`. Watch the spelling: the create, list and toggle tools use the plural `rules`, while the get, update and delete tools use the singular `rule`.